Claude 3 models showed consistently strong performance on software development work at GitLab, according to Taylor McCaslin, the company's Group Manager of Product, Data Science AI/ML. In Anthropic's customer story on GitLab, McCaslin said: "We see consistently strong performance from Claude 3 models for thoughtful, holistic, and contextualized code generation and other software development-related tasks." McCaslin attributed the result partly to Claude's long context window.